**Troubleshooting the offline Linux install of Claude Desktop on 3P**

These entries cover the offline `.deb` of Claude Desktop on third-party (3P), for Ubuntu 22.04 or later.

**`apt` stops with `Failed to fetch`.** The normal command, run from the folder that holds the file, is `sudo apt install ./claude-desktop-offline.deb`. It stops this way when `apt` can't reach a mirror. Run this instead:

```bash
sudo apt install --no-install-recommends ./claude-desktop-offline.deb
```

This form leaves out the packages for tasks, the sandbox, and SSH remote sessions. It also leaves out `gnome-keyring`, which the app needs to save sign-ins and encrypt saved keys unless the device has KDE Plasma. Install the skipped packages before people start work.

**`Failed to fetch` appears again with `--no-install-recommends`.** Claude Desktop needs the package named in the message. Install it first.

**Sessions don't start, and the app says to reinstall Claude.** Check whether `~/.config/Claude-3p` is on a file system mounted with `noexec`. Programs must be allowed to run from that folder, and reinstalling doesn't help.

**Commands in Code sessions fail or run outside the sandbox.** Run `ls /usr/bin/bwrap /usr/bin/socat`. If either file is absent, install `bubblewrap` and `socat`, since Code sessions run commands unsandboxed without them. On Ubuntu 24.04 or later, AppArmor is another possible cause: when it blocks the sandbox, shell commands fail or run outside it.

**You aren't sure that the install worked.** Run `dpkg-query -W claude-desktop` and look for a version ending in `+offline`, check the two sandbox files, then open the app and start a Code session and a task. A report of missing or damaged files, or a download error, calls for repairing the package.